When a Claude API request calls for a Python script, Claude first puts the code in a file and then starts it from the shell. No Python installation is needed, because the interpreter is already present in the sandboxed container. The writing step uses the file operations sub-tool and the running step uses a Bash command, and both are capabilities of the code execution tool.